Whenever claude-sonnet-5-6 declines partway through a lesson pack, a curriculum-writing tool throws the draft away and sends the bare prompt to a different model. The half-written lessons are lost each time.

Resumable Messages, a Claude Platform beta enabled with the header `resumption-2026-10-08`, offers a better route. If the refused request has it enabled, another model might be able to take over the turn. The refusal can carry a token at `stop_details.resumption.token`, and the tool sends that value back as `resumption.token` on the retry, within 5 minutes.

This resumption token replaces the fallback credit token, which is the token that otherwise earns a credit for retrying on another model. The credit is the same either way. Not every refusal has a token, and a restart on another model without one gets no fallback credit.